# Decision guide: how a month-end request is handled in Anthropic's small-business plugin

Three questions decide how a bookkeeping close begins in the small-business plugin (GitHub repository anthropics/knowledge-work-plugins).

**Does the owner want the whole close or the reconciliation alone?**

- A request to close the month or close the books goes to the /close-month command. The command runs the month-end-prep skill as its first link, then refreshes the forecast and distributes the close packet.
- The month-end-prep skill is used directly only when the owner wants the reconciliation by itself, with no forecast refresh and no distribution. The skill's own examples of such requests are "just reconcile, no packet," "what's missing from the books," "flag the duplicates and missing receipts," and "write the P&L narrative for this month."

**How many ledgers are connected?**

- With one, that ledger runs the close. The skill treats ledgers as peers, so any connected one will serve.
- With two, the skill tells Claude to ask which of them holds the books being closed. The second ledger is read only for what it uniquely holds, and a figure is never summed across both.

**Which month is being closed?**

- Step 1 of month-end-prep has Claude ask the owner for the target month.
- If the owner names none, the default is the prior calendar month.
- The month is confirmed with the owner before any data is pulled.

An owner who has both QuickBooks and Xero connected and says "just reconcile, no packet" is therefore served by month-end-prep directly. The skill calls for Claude to find out which of the two holds the books being closed and to confirm the target month before fetching anything.